# On-call runbook: a session that stays `running` with no replies

**Applies to:** Claude Managed Agents sessions (beta, header `managed-agents-2026-04-01`) created with async tools, where the agent makes tool calls from scripts that it writes and keeps working while they run.

**Alert:** a session has been `running` for a long time and users see no progress.

**Step 1: look for unanswered calls.** If our worker finds calls through webhooks, it may have missed some. The session stays `running` while other work continues, so a webhook for a call might never arrive. Open an event stream, or list the session's events even though its status is `running`. The permanent fix is one of the same two options.

**Step 2: check whether the agent stopped.** A model refusal or an error can halt the agent while its scripts stay open. Don't rule this out from `stop_reason` alone. Read all three:

- `stop_reason` (Java, PHP: `stopReason`; C#, Go: `StopReason`)
- `stop_details` (Java, PHP: `stopDetails`; C#, Go: `StopDetails`) on idle events
- `session.error` events

**Step 3: treat a stopped agent as a possible ongoing charge.** Session runtime accrues for as long as the open scripts work after the stop. Runtime can accrue even when the server has paused those scripts.

**Step 4: don't count on the budget as an exact ceiling.** Where the session has a budget, the server checks it at two points: before each model request, and when a script makes a call. Work that's already open can continue at the cap, so a list cost above the budget is possible. You can't add a budget to a session that was created without one.